**Commands and skills compared in the Finance & Accounting plugin**

Anthropic's Finance & Accounting plugin contains five slash commands and six skills. The commands are described by what they generate or compare, while the skills are described by the methods, formats and standards they cover. Set side by side by subject, they line up as follows.

| Subject | Command | Skill |
|---|---|---|
| Journal entries | `/journal-entry` | `journal-entry-prep` |
| Reconciliation | `/reconciliation` | `reconciliation` |
| Statements | `/income-statement` | `financial-statements` |
| Variances | `/variance-analysis` | `variance-analysis` |
| SOX (Sarbanes-Oxley) testing | `/sox-testing` | `audit-support` |
| Close management | None by that name | `close-management` |

For statements, the skill is broader than the command. `/income-statement` produces a profit and loss statement (P&L) with period-over-period comparison and variance analysis, whereas `financial-statements` covers income statement, balance sheet and cash flow statement formats with GAAP presentation and flux analysis methodology.

On variances, `/variance-analysis` breaks variances into drivers and supplies narrative explanations and waterfall analysis. The skill of the same name covers decomposition techniques (price/volume, rate/mix), materiality thresholds, narrative generation and waterfall charts.

In SOX work, `/sox-testing` generates sample selections, testing workpapers and control assessments. `audit-support` covers SOX 404 control testing methodology, sample selection, documentation standards and deficiency classification.

The remaining skill, `close-management`, deals with the month-end close checklist, the sequencing of tasks, their dependencies, status tracking and the close activities commonly done on each day.